The `workflow_run.status_ended` event reports that a dynamic workflow run in Claude Managed Agents (beta) has finished, and a prior `user.interrupt` does not suppress it. What might be missing after an interrupt is the agent's turn on the run's ending notice, in which the agent would respond to the run's end. A client that needs the outcome either sends a `user.message` or reads the run's `result` directly.